For months, an operator at a video-subtitling service pasted shell commands by hand to record which studios qualify for no-retention handling. The team wants that step in its Python backend. In the Anthropic Python SDK, marking an end customer as eligible for zero data retention (ZDR) is an update to that customer's user profile. Call the beta method and pass the beta yourself, in the SDK as in the CLI; without the beta header the update returns `400`.

```python
client = anthropic.Anthropic()

profile = client.beta.user_profiles.update(
    "uprof_011CZkZCu8hGbp5mYRQgUmz9",
    policy_attestations={
        "efs_edc_20261119": {
            "type": "list",
            "eligibility_list_id": "elst_011CZkZEw1jJdr7oATSiWoB2",
        },
    },
    betas=["platform-efs-attestation-2026-11-05"],
)

print(profile.policy_attestations)
```

Swap in the studio's own `uprof_` ID and the `elst_` ID of the eligibility list version that it was matched against. The printed `policy_attestations` shows the mark.